An image larger than the model's limits normally gets through the Claude Messages API, which scales it down instead of refusing it. That holds only up to the API's request limits; past them, a validation error comes back. It also excludes `tool_result` screenshots and zoom images for the computer use and browser use toolsets. A developer who prefers a rejection to a silent resize asks for one per image block through the `transformations` field:

```json
{
  "type": "image",
  "source": { "type": "base64", "media_type": "image/png", "data": "..." },
  "transformations": { "oversized_image": "error" }
}
```